The owner of a small coffee roasting company keeps hearing that customers now ask AI assistants what to buy. She wants to know whether her brand shows up in those answers and whether it is described warmly or coldly. She already works in Claude and would like to look into it there.

Conductor addresses this question. It is listed under plugins in the Claude marketplace on claude.com, and its stated purpose is to "Analyze your brand presence and sentiment in AI". Conductor is an MCP server, which offers Claude a set of named tools such as `ai_brand_insights` and `ai_citation_insights`. According to the listing, it retrieves proprietary performance metrics on a brand's visibility, sentiment and rankings. To start, she opens the Conductor page at claude.com/marketplace/plugins/conductor and selects "Add to Claude", a link that opens in a new tab.